**Which arguments go into `messages.create` in the Python SDK?**

*I've installed Anthropic's Python SDK and want a quick smoke test against Claude Opus 5.6 before I write real code. What should the call look like?*

A basic Messages API request passes three arguments: `model` for the model ID, `max_tokens`, and `messages`, a list in which each entry has a `role` and `content`. For a smoke test, one `user` message is enough:

```python
import anthropic

message = anthropic.Anthropic().messages.create(
    model="claude-opus-5-6",
    max_tokens=1024,
    messages=[{"role": "user", "content": "Hello, Claude"}],
)
print(message)
```

Here `anthropic.Anthropic()` creates the client and `messages.create` sends the request to `claude-opus-5-6`. Printing `message` shows the response object that came back.